Sofia inherited a pipeline from a colleague who left no notes. An agent job uses several S3 folders, and she has to work out where each one appears to the agent, which Region its bucket is in, and which one receives the results.

The session object of Managed Agents on Amazon Bedrock (beta) records this in `resources`. Each `s3_mount` entry, an S3 folder mounted into the sandbox, describes itself. This excerpt is from a Create Session response:

```json
{
  "type": "s3_mount",
  "mount_path": "/mnt/outputs",
  "region": "us-east-1",
  "is_output": true,
  "description": "The finished claim report",
  "instructions": null
}
```

`mount_path` is where the folder is mounted in the sandbox, and `region` is the bucket's AWS Region. `is_output` says whether the agent writes finished work there. `description` says what the folder holds and `instructions` says how the agent should use it; each is null if unset.